**Pre-launch checklist: most tools are on `auto`. What am I missing?**

Four companion controls. In Claude Managed Agents (beta), `auto` is the permission policy under which the server, not a person, decides to allow, deny, or pause each tool call, and it should be paired with:

1. **Limited networking**: set the environment's `networking.type` to `limited`, with only the hosts the agent needs.
2. **A key with narrow permissions**: the agent can do anything the key allows.
3. **A budget.**
4. **An alert on idle sessions**: a session paused for approval waits indefinitely.

These don't turn `auto` into human review. Any tool whose calls a person must see before they run needs `always_ask` instead.